**Q: A teammate told me multi-agent in Claude Managed Agents only works on Anthropic's first-party API. True?**

That's not right. Multiagent orchestration, where one agent coordinates other agents within a session, is offered on four platforms:

- Claude API
- Amazon Bedrock
- Claude Platform on AWS
- Claude Models on Google Cloud (Anthropic managed)

It is in beta on every one of them. The feature belongs to Claude Managed Agents, whose beta header is `managed-agents-2026-04-01`.

Amazon Bedrock comes with a restriction: an agent's `multiagent` block there takes only the `coordinator` type, so the `multiagent_20261001` type and advisor models aren't available. That note is specific to Bedrock, which is listed separately from Claude Platform on AWS.